**My Python worker for self-hosted Managed Agents needs to stop on Ctrl+C or SIGTERM without a traceback. What's the pattern?**

Run `worker.run()` as an asyncio task, cancel that task from signal handlers, and suppress the cancellation when you await it. This worker for the Managed Agents beta authenticates `AsyncAnthropic` with the environment key and declares a custom tool with `@beta_async_tool`:

```python
import asyncio
import contextlib
import os
import signal
from anthropic import AsyncAnthropic, beta_async_tool
from anthropic.lib.environments import EnvironmentWorker
from anthropic.lib.tools.agent_toolset import beta_bash_tool


@beta_async_tool
async def get_build_status(build_id: str) -> str:
    """Report the status of a build by its ID."""
    return f"Build {build_id}: passed"


async def main() -> None:
    environment_key = os.environ["ANTHROPIC_ENVIRONMENT_KEY"]
    environment_id = os.environ["ANTHROPIC_ENVIRONMENT_ID"]
    async with AsyncAnthropic(auth_token=environment_key) as client:
        worker = EnvironmentWorker(
            client,
            environment_id=environment_id,
            environment_key=environment_key,
            tools=lambda env: [beta_bash_tool(env), get_build_status],
        )
        task = asyncio.create_task(worker.run())
        loop = asyncio.get_running_loop()
        for signum in (signal.SIGINT, signal.SIGTERM):
            loop.add_signal_handler(signum, task.cancel)
        with contextlib.suppress(asyncio.CancelledError):
            await task


asyncio.run(main())
```

`run()` never finishes on its own, so the handlers are what end it. Put every tool the agent can call in `tools`, since the worker answers only those.